**Self-Check: Measuring Recurring Preserved-Thinking Breaks**

Preserved thinking on the Claude API (Claude Fable 5.2, Sonnet 5.5+ and other supported models) requires a replayed `thinking` block to match the `system` prompt, tools and messages that preceded it. Answer each item before reading on.

**1. Which four patterns make up Tier 3, the recurring tier?**
They are tail-kept compaction, background compaction, rolling truncation, and a pinned document that is rewritten every turn.

**2. What makes compaction "background"?**
The session keeps going while a second request writes the summary, which is swapped in afterward.

**3. What comes before choosing a remedy for a Tier 3 cause?**
Measuring the drops comes first.

**4. Which script does the measuring?**
`drop_block_probe.py` does. It replays a captured conversation with the controls turned on, then records what the API dropped and the reason, per turn and per conversation.

**5. `--self-test` exits non-zero. What does that tell you?**
The check is not running. The option makes three requests to prove that it is.

**6. What must be installed or configured?**
The probe and its companion `prefix_diff.py` need Python 3 and no other dependencies. They ship with the preserved-thinking migration workflow under `shared/preserved-thinking-migration/`. Credentials are required only for the probe's live modes and are never printed by either script.

**7. Where should the scripts be run from?**
Run them from the project directory, with the skill's base directory prefixed to the script path, so that relative capture paths resolve in the project.

**8. Which patterns does the `compact-2026-09-04` beta change?**
Under this on-demand compaction beta, keep-tail compaction and background compaction become append-only.